**The API accepted my schema plus two fallback models, then handed me a refusal anyway. Doesn't acceptance mean the fallbacks will run?**

Not with structured outputs. In the server-side fallback beta, the Claude API can accept a schema that it's unable to enforce on one of your fallback models. When that happens, no attempt runs on that model or on any entry after it, and the refusal comes back to you. Any request with a schema might get no fallback, so keep a refusal path in your code.

When a fallback does run during streaming, parse carefully. A refusal partway through can leave unfinished JSON ahead of the `fallback` block. Read the last `text` block instead of joining them all.